The Claude API is open to individuals and hobbyists. Anthropic welcomes people who use it on their own behalf, so a person working on a hobby project can use the Claude API without representing a company. One condition comes with that access: an individual's or hobbyist's use of the Claude API is subject to Anthropic's Commercial Terms of Service. Being a hobbyist does not take someone outside those terms.